While filling in `gateway.yaml` for Claude apps gateway on Google Cloud, a backend developer hunts for the place to paste a credential so the gateway can forward Claude Code requests to Google Cloud's Agent Platform. She also isn't sure which region to name.

No credential goes in the entry. In the `upstreams` block, which says where model requests are sent, `auth: {}` makes the gateway authenticate via Application Default Credentials from the runtime service account, the one granted `roles/aiplatform.user`:

```yaml
upstreams:
  - provider: vertex
    region: <your-region>
    project_id: <your-project>
    auth: {}
```

For `region`, she has two valid choices. She can set it to `global`, or she can name a region that offers each model her developers use. If she picks a specific region, she checks it against every Claude model on the team's list.